A record label's lawyer is sure that a fan's upload of a full song has no legal excuse. She asks why Claude makes her work through possible defenses when the answer seems obvious.

The takedown skill in the ip-legal plugin of Anthropic's claude-for-legal repository points to *Lenz v. Universal Music Corp.*, 801 F.3d 1126 (9th Cir. 2015). Under that case, a copyright holder must consider fair use before sending a DMCA takedown, even if the conclusion is "not fair use." The skill frames this as a consideration step that the sender must take and can prove they took, not as a judgment about fair use. In `/ip-legal:takedown --send`, Step 3 asks for her read on the four fair-use factors and her conclusion, then records the answer in the notice file. Her confidence does not let her skip the step.